After a batch fails inspection, a quality engineer wants to see what the sensors, inspectors, production line and maintenance crew were each doing around that moment. The `root-cause-capa` skill in the Claude for Manufacturing plugin does this work: it aligns sensor, inspection, production and maintenance data onto one timeline around an event. The timeline is only as good as the clocks behind it. The plugin's `time-config.md` file warns that when the clocks are off, the skill produces a spurious correlation, presents it confidently, and closes the investigation on the wrong cause. The engineer's protection comes earlier, in the `onboarding` skill's time interview, where each system's timezone is declared and then checked against an event recorded in two systems.